A news-summary service sends heavy traffic every morning, split between Claude Fable 5 and Claude Fable 5.1. The engineer planning the cutover to Claude Fable 5.2 assumes that the request capacity the service already relies on will carry over to the new model.

That assumption needs checking first. On Claude Platform, Claude Fable 5.1 and Claude Fable 5 share one rate limit. Claude Fable 5.2 is not part of it: `claude-fable-5-2` has its own rate limit, separate from the shared one. What the service knows about its headroom on the two older models therefore describes a different limit.

Check the rate limits for Claude Fable 5.2 before moving production traffic, and then update the model name. In Python:

```python
model = "claude-fable-5-1"  # Before
model = "claude-fable-5-2"  # After
```